Samir handles HR for a housing advocacy group. He worries that new rules on AI tools will contradict the staff handbook, or will sound as though a different organization wrote them.

The fix is to upload the group's existing policies before Claude drafts anything. This is the required context for having Claude write an AI policy, because those files show Claude the organization's existing commitments and language. Useful uploads may include:

- Data privacy or security policies
- A code of ethics or values statement
- A whistleblower policy
- Donor privacy policies, stewardship agreements or a donor bill of rights
- Employee handbook sections on technology use
- Vendor management or procurement policies
- Program overview or policy documents

Samir attaches the ones his group has, as in Claude Academy's example with PDFs of a privacy policy and a code of ethics, and tells Claude to align the AI policy with current standards.